Anthropic's `k12-check-for-understanding` skill includes handover rules for a formative math check made as a slide deck with a teacher guide. It tells Claude to give the teacher the links in plain words and not to talk about tools or formats. For revisions, the instruction is narrow: Claude changes the affected slide and its place in the teacher guide, and nothing else.